**Tracking certificate expiry yourself on a Compose tunnel host**

In one configuration of a Claude Enterprise MCP tunnel on Docker Compose, renewing the proxy's certificate ahead of expiry is entirely your job, since neither a renewal job nor a setup component runs. You get there in order: the certificate check has to pass, the `setup` service comes out of `docker-compose.yaml`, and `tls.crt` and `tls.key` go into `data/` with mode 0600 and owner 65532:65532. A failed check means that you stop before the later steps. The option is called "Your own server certificate".